**Q: How does the Rust client from the "Build an MCP client" tutorial actually talk to Claude? I can't spot an SDK call.**

It makes the HTTP request itself. In the Rust version of the Model Context Protocol (MCP) client tutorial, a helper method named `request_model` handles every call to Anthropic's Messages API. Each time it runs, it reads `ANTHROPIC_API_KEY` from the environment:

```rust
let api_key = std::env::var("ANTHROPIC_API_KEY").context("ANTHROPIC_API_KEY is not set")?;
```

The helper then POSTs the conversation history as JSON to the `/v1/messages` endpoint. Two headers go with the request: `x-api-key`, which carries the key, and `anthropic-version`. The key lookup is part of every call, so if the variable is missing when `request_model` runs, the method returns the error `ANTHROPIC_API_KEY is not set`.